`ant beta:agents archive` and `ant beta:environments archive` tear down the assistant-ui × Claude Managed Agents quickstart, using IDs that `jq` reads from `claude-lock.json`. Removing the lock file afterwards lets the next `ant apply` create fresh resources.

```bash
ant beta:agents archive --agent-id "$(jq -r '.resources["./agents/spreadsheet-analyst.md"].id' claude-lock.json)"
ant beta:environments archive --environment-id "$(jq -r '.resources["./environments/spreadsheet-analyst.yaml"].id' claude-lock.json)"
rm claude-lock.json   # so the next `ant apply` creates fresh ones
```

Teardown is optional: the agent and environment are durable and reused, and the setup guide says to keep them. Sessions are cheap and can be archived from the sidebar or left alone.